The `fto-triage` memo, from the ip-legal plugin of Anthropic's claude-for-legal repository, charts each independent claim of each selected patent. It quotes the exact claim text, marks every element with a basis, and states a literal read.

```markdown
| Element | Practiced by the product? | Basis |
|---|---|---|
| [element 1] | [yes/no/possibly] | [mapping or gap] |
```

Doctrine of equivalents and indirect or divided infringement are labeled "flag only". A plausible equivalents read requires attorney construction, and a read depending on induced, contributory or divided infringement requires attorney analysis.